Upload custom apps is the option in the Microsoft 365 Admin Center that accepts the Claude for Outlook manifest file, which an administrator uses to deploy the add-in without the store. It is on the Integrated apps page, reached at admin.microsoft.com through Settings, then Integrated apps. After selecting Upload custom apps, the administrator picks Office Add-in, chooses the option to upload a manifest file from the device, selects the downloaded file, and uploads it.